**How long built-in browser logins last**

The built-in browser in Claude Desktop keeps your logins across sessions until you clear your browsing data or they expire. Anything you sign in to inside it is available to Claude in future Cowork sessions on that computer. Be deliberate about which sites you sign in to, especially sites that handle money or personal information.